A Claude Code hook script that ends with, say, exit code 1 and no valid JSON on stdout lets the action go ahead on most events. The same holds for any code besides 0 and 2. Events such as `WorktreeCreate` are different, since they define their own exit code rules. Some hooks also block the action when they fail, and one example is a hook whose `onFailure` setting is `"block"`.